**Q: I assume the revenue lines in a model built with Anthropic's dcf-model skill each carry a nested IF that checks which scenario is active. Is that right?**

No. The dcf-model skill in the anthropics/financial-services repository has revenue formulas point at a consolidation column, a set of cells whose INDEX formulas pull the selected scenario's assumptions. Year 1 revenue looks like this:

```
=D29*(1+$E$10)
```

Here D29 is prior-year revenue, and `$E$10` is the consolidation cell holding the INDEX formula for FY1 growth, driven by the case selector in `$B$6` (1=Bear, 2=Base, 3=Bull). According to the skill, this is cleaner than embedding IF statements in every projection formula and makes it much easier to audit which scenario assumptions are being used.